Hundreds of residents chat at once with a city council's waste-sorting assistant, a Ruby service on Claude Fable 5.2. The provider has no server-side refusal fallbacks, so the SDK retries declined requests on another model. The developer stored the object that those retries use in a single global constant shared by all chats.

That scope is too wide. In the Anthropic Ruby SDK, `Anthropic::BetaFallbackState` belongs to one conversation. Create one when a chat starts, keep it with that chat, and pass the same object on each of its `client.beta.messages` calls:

```ruby
state = Anthropic::BetaFallbackState.new  # once per resident's chat

client.beta.messages.create(
  model: provider_model_id,
  max_tokens: 16000,
  messages: chat_history,
  request_options: {fallback_state: state}
)
```

A fresh object on every turn would also miss the per-conversation rule. The client must be built with `middleware: [Anthropic::BetaRefusalFallbackMiddleware.new([{model: ...}])]`, naming that provider's model ID, and `fallbacks` is omitted.